How do you put a number on a bug? The developer of a 3D-printer troubleshooting bot on Claude Sonnet 5.5 has been ranking history-rewriting defects by gut feeling and wants something defensible.

On the Claude API, preserved thinking invalidates `thinking` blocks that follow an edit to content already sent. The migration workflow's probe replays a slice of conversations, and its per-conversation summary supplies two values: the pattern carried by the diagnosis of the first break, and `distinct_dropped_blocks`. Group conversations by that pattern, then add up `distinct_dropped_blocks` within each group. With made-up figures:

```text
re-rendered system prompt: 14 + 9 + 11 = 34
trimmed tool results:       3 + 2      =  5
```

Each total is that cause's turns of reasoning lost, so the prompt comes first. A conversation counts toward the pattern on its first-break diagnosis. `model_binding_mismatch` entries come from a separate check and are counted apart from prefix breaks.